**How do I log in to Anthropic's `ant` CLI over SSH? There's no browser on the box.**

Add the `--no-browser` flag. By default, `ant auth login` opens a browser-based OAuth flow against the Claude Console. On a remote host, or anywhere without a local browser, the flag makes the CLI print the authorize URL instead. Complete the authorization at that URL, then paste the code you get back into the terminal.

```bash
# With a local browser:
ant auth login

# On a remote host without a browser:
ant auth login --no-browser
```

Either way, the resulting credentials are stored under `$ANTHROPIC_CONFIG_DIR`, whose default location depends on your operating system.